A garden-supply retailer bought a small competitor in the spring, and its analyst finds that the annual plan says little about the acquired stores. Sales also swing with the seasons, and the CEO has asked how far expectations have drifted since planning. The analyst needs something suitable to measure against in each case.

The variance-analysis skill in Anthropic's finance plugin describes three comparisons that fit. Actual vs Prior Period serves trend analysis and sequential performance, and it is useful when budget is not meaningful, as with new business lines or after an acquisition. That covers the acquired stores. Actual vs Prior Year serves year-over-year growth analysis and gives a seasonality-adjusted comparison, which addresses the seasonal swings. Forecast vs Budget shows how expectations have changed since planning and helps identify planning accuracy issues, which answers the CEO's question.